A moving company's dispatch agent can call an in-house function that reassigns trucks. Today the backend executes every such request the moment it arrives. The developer wants a gate on it and expects a one-line change.

In Claude Managed Agents (beta), the line is a `permission_policy` field in the custom tool's own definition, for example `"permission_policy": {"type": "always_ask"}`. Two steps come before it, because the application runs custom tools itself. First, make the backend act on each call's `evaluated_permission`: run the tool on `allow`, confirm first on `ask` and run it only if approved, and skip it on `deny`. Without that check, it can run denied calls or calls awaiting approval. Second, update to the latest SDK version, since older tool runners and environment workers can run denied calls too. Python SDK 2.16.0, TypeScript SDK 1.16.0, Go SDK 2.17.0 and later handle this logic, though the application still sends `ask` confirmations.